**Exact label strings in Anthropic's sample Claude ticket router? I'm building the lookup table that maps them to queues.**

Your table needs three keys. The prompt gives Claude a closed list of valid intents (category labels), with each one in an `<intent>` tag and the whole set inside an `<intents>` block:

```
<intents>
<intent>Support, Feedback, Complaint</intent>
<intent>Order Tracking</intent>
<intent>Refund/Exchange</intent>
</intents>
```

Watch the punctuation when you parse. `Support, Feedback, Complaint` is a single combined label, so splitting on commas would break it into pieces that aren't valid intents. `Refund/Exchange` is likewise one entry. The prompt asks Claude to choose only one of these for each ticket.